# Code review: task listing and deletion against SEP-1686

This review checks a TypeScript client and its server against SEP-1686 (Tasks, created 2025-10-20), the Model Context Protocol proposal that records the experimental tasks feature of the `2025-11-25` specification. The client acts as requestor (it sends task requests) and the server as receiver (it runs them).

**Finding 1: the client computes its own cursor.**

```typescript
// response is the result of a tasks/list request
const params = { cursor: String(Number(response.nextCursor) + 1) };
```

Requestors MUST treat cursors as opaque tokens, with no attempt to parse or modify them. The value goes back unchanged:

```typescript
const params = { cursor: response.nextCursor };
```

`cursor` is an optional string and the only parameter defined for `tasks/list`, so the first request can omit it.

**Finding 2: the server truncates the list silently.** Limiting the number of tasks per response is correct, since receivers SHOULD use cursor-based pagination. The defect is that `nextCursor` is never set. A receiver MUST include it whenever more tasks are available.

**Finding 3: the server hides finished tasks from the list.** Those tasks still answer `tasks/get` for the same client. The rule is firm: a task that a requestor can retrieve through `tasks/get` MUST be retrievable through `tasks/list` for that requestor. The filter has to go.

**Finding 4: deletion is only partly right.** The server rejects `tasks/delete` for tasks that have not reached a terminal status. That is allowed, because receivers MAY accept or reject delete requests at their discretion, limit them to certain statuses, or not support deletion at all. After accepting a request, however, this server removes the task and keeps its stored result. It SHOULD delete the task along with all associated results and metadata.